The **Credentials** list in **Settings > Capabilities** may lack a site for which you want to save a Claude Science (beta) API key. To get it listed, add or turn on the plugin that covers the site. Then allow the site if it is waiting after a plugin update, and remove it from your allowed websites; an Owner does those two steps on Team and Enterprise plans. When no plugin lists the site, saving a key for it isn't possible, although some services offer sign-in through a connector.